**Worked example: planning a host tool on the Zoom Windows Meeting SDK**

A developer is building a Windows tool for someone who hosts recorded training sessions. The tool should join audio muted, let people in from the waiting room, record, send files in chat and offer broadcast features. In the SDK, each of these belongs to a controller, a singleton fetched from `meetingService` after the meeting is joined.

Audio comes first, and it is a basic Level 2 feature. The host joins VoIP and mutes itself, using user ID 0 to mean self:

```cpp
IMeetingAudioController* audioCtrl = meetingService->GetMeetingAudioController();
audioCtrl->JoinVoip();
audioCtrl->MuteAudio(0, true);  // 0 = self
```

Admitting or denying arrivals goes through `IMeetingWaitingRoomController` (`GetMeetingWaitingRoomController()`), which also holds waiting room settings. Listing, renaming or removing users and changing roles goes through `IMeetingParticipantsController` (`GetMeetingParticipantsController()`). If the sessions later become webinars, `IMeetingWebinarController` (`GetMeetingWebinarController()`) adds webinar-specific controls and panelists. All three are cross-platform.

Recording, local or cloud, uses `IMeetingRecordingController` (`GetMeetingRecordingController()`), and handouts travel through `IMeetingChatController` (`GetMeetingChatController()`), which handles chat and file transfer. The similarly cross-platform `IMeetingRawArchivingController` (`GetMeetingRawArchivingController()`) provides raw archiving for compliance, a different job that this tool does not need.

Broadcast features come from the Windows-only `IMeetingProductionStudioController` (`GetMeetingProductionStudioController()`). The Zoom plugin's hierarchy guide lists two other Windows-only controllers the developer reviews and skips: `IMeetingAANController` (`GetMeetingAANController()`), described there as Advanced Audio Networking, and `IMeetingRemoteSupportController` (`GetMeetingRemoteSupportController()`), for remote support features.